# Decision guide: spend limits and cost reporting with the Anthropic PHP SDK

Teams that track spending from PHP can use these questions to choose a minimum version of the Anthropic PHP SDK.

**Do you need to see a Console organization's usage-tier spend cap?**
Use 0.59.0 (2026-10-15) or later. That release began returning the cap as a spend limit. The entry is read-only, so a tool can display it but should not offer to edit it.

**Do you need to narrow the spend limit list to one workspace?**
Use 1.0.0 (2026-10-21) or later, which added a `workspace_id` filter to listing spend limits, along with the `usage_tier` scope type. Plan time for this step: 1.0.0 also added support for API version 2026-10-21, and that was marked as a breaking change.

**Are you building a new usage or cost report?**
Choose the usage and cost reports by dimension, which 1.2.0 (2026-10-23) added. The same release marked the older reports as legacy, which makes them the weaker choice for new code. Version 1.2.0 also brought support for message threads.

**Do you want generally available methods?**
Version 1.4.0 (2026-11-02) added generally available (GA) methods for analytics, spend limits and role-based access control (RBAC). It also added `user_profile_id` to External Keys and Workspaces, and two session error types, `tool_use_limit_reached_error` and `compaction_limit_reached_error`.

| Need | Minimum PHP SDK version |
|---|---|
| Read-only usage-tier spend cap | 0.59.0 |
| `workspace_id` filter, `usage_tier` scope type | 1.0.0 |
| Reports by dimension | 1.2.0 |
| GA analytics, spend limit and RBAC methods | 1.4.0 |

A dashboard that needs all four rows should require 1.4.0.